`cache_control`, the Claude API field that marks a prompt cache breakpoint, can't be placed on a thinking block. Thinking blocks still get cached, because they are included in the content that comes before a later breakpoint. When those cached blocks are read, they count as input tokens. That count applies even though the developer does not see the blocks again.